When the goal is a model that excels at a highly tailored workflow, one popular approach is to make a customized version of an existing model and train it for that work. Anthropic, writing on July 10, 2024, about customizing Claude 3 Haiku in Amazon Bedrock, described this approach as a way to improve model performance. The technique is called fine-tuning.